**Q: I thought a Slack bot had to sit behind a public URL to receive events. I only have my laptop. Can I still try the Claude Cookbook data analyst bot?**

You can. The Python Slack data analyst bot built on Claude Managed Agents (Claude Cookbook, April 8, 2026) uses Socket Mode, in which Slack delivers events over a WebSocket, so no public URL is needed.

The recipe's app manifest, `slack_app_manifest.yaml`, enables Socket Mode along with the required scopes. To set up the Slack side:

1. Create a Slack app by choosing Create New App → From a manifest.
2. Paste in `slack_app_manifest.yaml`.
3. Install the app to your workspace.
4. Run `/invite @databot` in a channel where you want the bot.